Request from a hackathon channel: "Need copy-paste Go for a Claude tool a human can veto. Using the beta tool runner."

Build it with `toolrunner.NewBetaToolFromJSONSchema` and make approval the handler's first step, because the runner always runs requested tools and your loop can't deny them:

```go
type SendEmailInput struct {
    To string `json:"to" jsonschema:"required"`
}

sendEmailTool, err := toolrunner.NewBetaToolFromJSONSchema("send_email", "Send an email",
    func(ctx context.Context, input SendEmailInput) (anthropic.BetaToolResultBlockParamContentUnion, error) {
        if !approved(input.To) {
            return anthropic.BetaToolResultBlockParamContentUnion{}, fmt.Errorf("denied by the user: %s", input.To)
        }
        if err := sendEmail(input.To); err != nil {
            return anthropic.BetaToolResultBlockParamContentUnion{}, err
        }
        return anthropic.BetaToolResultBlockParamContentUnion{
            OfText: &anthropic.BetaTextBlockParam{Text: "sent to " + input.To},
        }, nil
    },
)
```

You write `approved` and `sendEmail` yourself. A denial reaches Claude as a `tool_result` with `is_error: true`, and nothing is sent. Handlers for one turn run concurrently, so `approved` must be safe to call in parallel. Keep `MaxIterations` set to bound the loop.